Rosa, an internal tools engineer, has the identifier of a file that a colleague added to a Claude project, and she wants a script to read what that file says. Her current approach is to ask the colleague to paste the text into a message.

The Compliance API, part of the Claude API, has an endpoint for this called Get project document content. It is a GET request to `/v1/compliance/apps/projects/documents/{document_id}`, and it returns detailed information about one specific project document, with the document's text included.

```bash
curl https://api.anthropic.com/v1/compliance/apps/projects/documents/$DOCUMENT_ID \
    -H 'anthropic-version: 2026-10-21' \
    -H "Authorization: Bearer $ANTHROPIC_COMPLIANCE_API_KEY"
```

Each call covers a single document. Rosa sets `DOCUMENT_ID` to the identifier she has, sends the request, and reads the text from the `content` field of the JSON response.